**One of my teammates is hitting an error in Claude and I'm contacting support for him. What should I put in the message?**

Put three things in your very first message to Anthropic support:

- your teammate's work email address
- any error messages or screenshots
- when the issue started

Supplying these up front spares you an extra round of questions, which matters because support is asynchronous and each exchange means waiting for a specialist's reply. If you'd like your teammate in the conversation directly, note that a conversation opened in the support messenger includes only you. You can bring him in by replying from the email thread and cc'ing him.